# Pointing at a rulebook that is already uploaded

A board-game café has a Rust table assistant that settles rules disputes. The rulebook was uploaded to Claude Platform earlier and its ID is stored in the café's database, yet the code still loads the file from disk and attaches its contents to every question.

The Anthropic Rust SDK (beta) can refer to an uploaded file by its ID. `DocumentBlockParam::from_file_id()` takes that ID and creates a document block, a part of a user message that holds a document:

```rust
let question = MessageParam::user([
    DocumentBlockParam::from_file_id("file_abc123").into(),
    ContentBlockParam::text("Can a player trade on the first turn?"),
]);
```

Here `file_abc123` stands in for the rulebook's real ID. An uploaded file is one of four starting points for Claude API requests in this SDK, since images and documents can also be created from bytes, a URL or base64 data.